**Load shedding in MCP SEP-2322**

Load shedding is a use case for `requestState` in Model Context Protocol proposal SEP-2322 (created 2026-02-03, Final). Server instance A, having done significant computation on a tool call, decides it is too heavily loaded. It sends an incomplete response that holds its accumulated state in `requestState` and leaves out `inputRequests`, the field used to ask the client for input. The client retries with `requestState` attached, and the load balancers route the retry to instance B. Instance B picks up the computation from that state and eventually returns a complete response.